Fifty support emails sitting in a folder do not yet measure anything about the Claude-powered app that drafts replies to them. Two more pieces are needed: something that passes each email through the app, and something that grades each drafted reply. Once the inputs, the means of running them and the grading method all exist, the developer has an eval. This three-part definition is the one that `/claude-api build-eval`, a command in the `claude-api` skill, works from.